An online shop's catalog assistant imports thousands of product photos in the background. Its developer makes an extra API request each time a merchant leaves mid-import, only to report that the import was dropped, and wonders whether that request is needed.

It isn't. The import is an async tool call on the Claude Messages API, one answered with a `running` result and finished later. Once the application has stopped work on a conversation, it can simply store a `failed` `tool_result` for the call in `messages`. That result takes effect the next time the conversation is sent.

The case differs when the merchant cancels one import and keeps chatting. To end a single call while the conversation continues, the app sends the `failed` result in its next request. In both cases, the app stops the import itself in its own code.